CSV mode in the ad-manager skill of Anthropic's small-business plugin keeps the same approval blocks, dollar figures and one-change-at-a-time discipline. Only the last line differs: "Proceed?" is replaced by a numbered click path, as in this example.

```
To make this change:
  1. Ads Manager, Campaigns tab
  2. Click "Spring Tune-Up"
  3. Edit, then Budget
  4. Change Daily Budget from USD 60.00 to USD 75.00
  5. Publish
```

Afterward, the skill tells Claude to offer to check back in two weeks and read the next export.